# Annotated listing: the Python script that registers MCP tools on an agent

Wrapping an MCP server as custom tools in Claude Managed Agents (beta) takes two programs. The one below declares the tools. A self-hosted sandbox worker, authenticated with the environment key, later connects to the same server and serves them.

```python
import asyncio
from typing import Any, cast
from anthropic import AsyncAnthropic
from anthropic.types.beta import BetaManagedAgentsCustomToolParams
from mcp import ClientSession, types
from mcp.client.streamable_http import streamable_http_client  # (1)

MCP_SERVER_URL = "http://mcp.internal.example.com:8000/mcp"


def to_custom_tool(tool: types.Tool) -> BetaManagedAgentsCustomToolParams:  # (2)
    return {
        "type": "custom",
        "name": tool.name,
        "description": tool.description or tool.name,
        "input_schema": cast(Any, tool.inputSchema),
    }


async def main() -> None:
    async with (
        streamable_http_client(MCP_SERVER_URL) as (read, write, _),
        ClientSession(read, write) as mcp_session,
        AsyncAnthropic() as client,  # (3)
    ):
        await mcp_session.initialize()
        listed = await mcp_session.list_tools()  # (4)
        agent = await client.beta.agents.create(
            name="Internal tools agent",
            model="claude-opus-5-6",
            tools=[
                {
                    "type": "agent_toolset_20260401",  # (5)
                    "configs": [
                        {"name": "web_search", "enabled": False},
                        {"name": "web_fetch", "enabled": False},
                    ],
                },
                *[to_custom_tool(tool) for tool in listed.tools],
            ],
        )
        print(agent.id)


asyncio.run(main())
```

1. This import needs `mcp` 1.24 or later, the release that renamed `streamablehttp_client` to `streamable_http_client`. Install with `pip install "anthropic[mcp]" "mcp>=1.24"`.
2. MCP's `name`, `description` and `inputSchema` map one to one onto the custom tool. A tool with no description uses its name, and the cast hands over the schema dictionary unchanged. No `permission_policy` is set here, so add one to each tool.
3. The client authenticates with your Claude API key (`ANTHROPIC_API_KEY`). Run the script wherever you create agents, not on the worker host.
4. Tools are listed after the session is initialized. When the server paginates its tool list, declare every page, and have the worker list the same pages.
5. The built-in toolset stays on the agent, with `web_search` and `web_fetch` disabled through `configs`.